A veterinary researcher reviews her RNA sequencing run and sees that few reads mapped to the genome. On a second batch, the pipeline could not work out the strand direction of the libraries.

The reference page for nf-core/rnaseq 3.22.2, in the nextflow-development skill of Anthropic's Bio-Research plugin, has troubleshooting advice for both problems.

For a low alignment rate, it advises two checks. She should verify that the genome matches the species that she sequenced, which means reviewing the `--genome` value or the custom `--fasta` file she supplied. She should also check FastQC for adapter contamination.

The second problem concerns strandedness, which is inferred from the data when the samplesheet (the CSV listing the samples) says `auto`. If detection fails, the reference advises specifying strandedness explicitly, and it shows this flag:

```bash
--strandedness reverse
```